**`plugin_errors`**

`plugin_errors` is an optional array on `SDKSystemMessage`, the TypeScript Agent SDK's system initialization message, that lists plugin load failures. An entry covers one of two cases: a plugin that didn't load and is therefore absent from `plugins`, or a plugin that loaded without one of its parts, such as its hooks file. When nothing failed, the key is omitted. The type declares it in Agent SDK v0.3.283 or later.

```typescript
plugin_errors?: {
  plugin: string;
  type: string;
  message: string;
  path?: string;
}[];
```